**Where the `diff` mod runs git**

Claude Code's `diff` mod runs git itself only in the repository the session started in. The limit exists because git obeys a repository's own settings, which can start other programs. Any other repository is read through `$.vcs.diff`. That call refuses some repositories, such as one the person hasn't trusted if its settings are unusual or commands run in a sandbox. The `/diff` pane then says `Diff unavailable`, with the reason.